A `Cd` deny rule in Claude Code restricts the `/cd` command, which moves the session to another directory. The bare rule `Cd` disables `/cd` entirely, while `Cd(<path-pattern>)` blocks only the targets that match the pattern. Deny rules check every spelling of the target, including each symlink hop it resolves through, so a rule written for one path also blocks targets that resolve to that path. This example turns `/cd` off:

```json
{
  "permissions": {
    "deny": ["Cd"]
  }
}
```